**Is `PrefixMismatchBehavior` a different option from `prefix_mismatch_behavior`? I've seen three spellings in our repos.**

They are one option, spelled to suit each Claude SDK. The beta fields that control and report on preserved thinking, where a model such as Claude Fable 5.1 checks returned thinking blocks against their conversation, map like this:

| API and Python | Java, PHP | C#, Go |
| --- | --- | --- |
| `block_binding` | `blockBinding` | `BlockBinding` |
| `prefix_mismatch_behavior` | `prefixMismatchBehavior` | `PrefixMismatchBehavior` |
| `input_transformations` | `inputTransformations` | `InputTransformations` |

The first two belong to the request's `thinking` settings, and the third is the response array that lists dropped blocks. In any language, the mismatch setting needs the `thinking-binding-controls-2026-08-01` beta header, plus `compact-2026-09-04` when you use compaction.